An "in process" listing on the FedRAMP Marketplace reflects Anthropic's pursuit of a Moderate authorization by way of the FedRAMP 20x program. FedRAMP certifies cloud services, and the product concerned does not hold that authorization today. No confirmed timeline is available yet, according to Anthropic. The product going through this process is Claude Enterprise.